**Where to try Claude, as of July 2024**

Someone who wanted to experiment with Claude had two routes, based on a reference answer written for the evaluation set in Anthropic's Claude Cookbook guide "Retrieval augmented generation". One route was claude.ai, and the other was the web Console that Anthropic provides. The guide was published on July 2, 2024, so this pair reflects the options named at that time.